**Briefing for Claude Enterprise Admins: The Claude Security Public Beta**

*What was released.* Anthropic announced on October 21, 2026 a version of Claude Security, its code-scanning product, that keeps scanning as code changes.

*Who can get it.* The release is a public beta for Claude Enterprise customers. An admin enables it in the admin console.

*Cost offer.* Alongside the beta, Anthropic offered organizations up to $25,000 in free usage credits each month for two months. The credits cover usage through December 31, 2026, and the offer is subject to its full terms.

*Permissions to set.* The October 2026 version brought role-based access controls, which let admins grant permissions by role. Three decisions fall to the admin: which people may create projects, which people may view them, and which people may triage findings, the issues that scans surface.

*Where results go.* Findings can be sent into the organization's own tools through an API. Claude Security is also offered as an MCP connector, a connection that makes it available inside two other Anthropic products, claude.ai and Claude Code.

*Points for an admin to settle.* Turn the beta on in the admin console, read the full terms of the credit offer and note the December 31, 2026 usage cutoff, assign the create, view and triage permissions, and decide whether findings will be reached through the API, the MCP connector, or both.